The Constant Contact app for Claude starts its work from a description. A user says what email they want, and the app does two things with that request, according to its listing in the Claude marketplace: it generates the email's HTML, and it renders a live preview of the result.